The morning after a software company reported, an analyst pulls the average of analysts' forecasts from a data terminal and cannot tell whether to use today's figure or the one from before the announcement. That average is the consensus estimate, the benchmark for calling a beat or a miss. The best-practices reference of the earnings-analysis skill, in Anthropic's anthropics/financial-services repository, settles it in the timeliness checklist: consensus estimates must be pre-earnings, not post-earnings. The citation checklist in the same reference supports the rule by asking that the beat/miss analysis cite its consensus source, such as Bloomberg or FactSet, with an "as of" date at the pre-earnings close. The analyst should take the earlier figure and record that date beside it.